What happens to a customer who turns out not to be eligible? Their Claude requests don't belong in the workspace that serves your eligible customers, because the setting there covers every request the workspace receives. You route them through another workspace that has the feature switched off. The feature is Enterprise Frontier Safeguards (EFS), currently in beta for customer traffic, and an ineligible customer can't receive it through your company.